**Frontmatter Options Reference in example-command**

The example-command skill, part of the Claude Code example-plugin in `anthropics/claude-plugins-official`, contains a "Frontmatter Options Reference". It lists five fields that skills in the `skills/<name>/SKILL.md` layout support in their frontmatter, the YAML block at the top of the file:

- `name`: the skill identifier
- `description`: the short text shown in /help
- `argument-hint`: hints about command arguments
- `allowed-tools`: pre-approved tools
- `model`: a model override

The skill's own frontmatter sets the first four of these and has no `model` line.